**Q: Ran `ant auth login` after a 401. What do I pass to the Claude SDK client now, and does the same go for hand-written HTTP calls?**

Pass nothing. After `ant auth login`, leave the client constructor empty. That is one of the two standard fixes for 401 `authentication_error`, and the other is setting the `ANTHROPIC_API_KEY` environment variable.

With raw HTTP you set the header yourself. An OAuth token goes in the `Authorization` header:

```
Authorization: Bearer <token>
```

Do not put the token in `x-api-key`. An OAuth bearer token sent through `x-api-key` is itself a cause of 401 from the Claude API.